Three versions of the same deck are circulating at Viktor's travel company, because he emails a new copy whenever conversion numbers update. The finance lead quoted the oldest one in a meeting.

Claude Cowork can produce an output that is refreshed instead of re-sent. Asking for a shared artifact that can be refreshed from the underlying data gives stakeholders one link, so decks don't have to go out again when the data changes.

Viktor adds this to his ad performance recap prompt: "create a shared artifact I can refresh from the underlying data." Cowork writes the artifact link back to his working folder, next to the analysis and the recap deck. He passes that link to stakeholders. If he later schedules the recap with /schedule, he can include "refresh the artifact" as one of the steps.